**Claude artifacts and customer-managed encryption keys**

Claude artifacts gained support for customer-managed encryption keys, meaning encryption keys that the customer manages. Anthropic announced the support in the changelog entry that took Claude Docs, Claude Slides, and Claude Design out of beta. That entry listed two other changes for artifacts: admins choose which artifact templates their organization uses, and sharing outside the organization is possible if the admin allows it.